**About 30 minutes of reconnecting after a network blip in Claude Code**

About 30 minutes is how long Claude Code 2.1.232 keeps retrying a remote session's connection after a network blip. The same version fixed a quiet handover: if another Claude Code on the machine still holds the remote link, resuming a conversation leaves it in place rather than taking it unannounced. To shift it on purpose, the Claude Code changelog says to run `/remote-control` there. Both changes concern the feature named Remote Control.